**Q: Who can upload a certificate authority to an MCP tunnel in Claude Enterprise, and which files do they need from me? Cert plus key?**

Only the certificate. Send `ca.crt` and keep the key of the certificate authority (CA) secret; the upload doesn't involve it.

The person who adds it must hold the Owner or Primary Owner role. In claude.ai, they go to **Organization settings > Tunnels** (https://claude.ai/admin-settings/tunnels), open the page for the tunnel in question, and choose **Add certificate** to add the file.

Make sure this happens before you deploy any server certificate signed by that CA, since requests fail unless the CA is active on the tunnel. The CA should be dedicated to the tunnel and meet the CA certificate requirements.